On a Tuesday afternoon, a developer's Claude Code session stops working, and coworkers in sales report that Claude has stopped for them too. The company is on a self-serve Claude Enterprise plan, where an empty credit balance explains this symptom. On self-serve plans, usage is bought upfront as credits, which draw down as people use Claude and Claude Code. The credits sit in one pool shared by the whole organization, and any team member can draw from it, so nobody has a reserved portion. Once the pool is empty, usage stops until someone purchases more. Only certain people can do that: an Owner, the Primary Owner, or someone in a custom role whose Billing permission is set to "Can manage". The developer should ask one of them to check the balance and buy credits.